After protected health information lands in a Slack channel where Claude is active, that channel's stored transcripts and memory need to be wiped right away by an Owner. The wipe doesn't cover workspace notes saved from a public channel, which belong to the workspace rather than the channel. In the admin settings of Claude Tag, Anthropic's Claude app for Slack, the Owner opens the channel's page from the **Channels** tab under **Claude's access** and, when the **⋯** menu shows it, selects **Remove this scope**.